**Q: Setup code at the start of a Claude Code session. Which hook? Fresh starts only.**

SessionStart. It fires at the start of a session and primes the environment. To restrict it to fresh starts, use the `startup` source. That restriction matters because SessionStart can also run right after compaction, when Claude condenses a long conversation, which is what its `compact` matcher is for. Two behaviors are worth knowing before you write the script. Plain text that the hook prints to standard out with exit code 0 is added to Claude's context. SessionStart also ignores blocking, so a failing hook shows its standard error to you only and the session carries on.